**When thinking blocks must be removed by hand**

A request to Claude Haiku 5.5 or Claude Sonnet 5.5 that uses a non-adaptive thinking setting cannot rely on the Claude API to clear thinking blocks from turns reinserted after a `compaction` block, the summary from the threshold compaction beta. The developer filters out `thinking` and `redacted_thinking` blocks in code. Automatic dropping on these models requires `thinking: {"type": "adaptive"}`, along with the `thinking-binding-controls-2026-08-01` beta header and `prefix_mismatch_behavior` set to `"drop_block"` in the thinking block binding settings.